**Claude Console pages that use the AWS gateway**

The AWS gateway is the path through which many Claude Console pages read and write data on Claude Platform on AWS, and IAM actions govern access there. These pages go through it: **Files**, **Skills**, **Batches**, **Sessions**, **Environments**, **Credential vaults**, **Memory stores**, **Webhooks**, and the **Encryption keys** section. **Workspaces** goes through it except for spend limits. **Agents** does too, except for the **Observability** tab, which shows an agent's session analytics.